**`configs` and the keyboard tools of a computer toolset driver**

`configs` can turn individual tools off when you construct a driver for the beta computer toolset in the Claude Python or TypeScript SDK. Without it, each computer tool that the driver implements is on. That default matters for `type`, `key` and `hold_key`: while any of them is implemented and enabled, the constructor demands a `confirm` callable, your function for approving calls, and raises a configuration error if there is none. Turning those tools off in `configs` is the one exception to the requirement.